**Finding the endpoint list for Anthropic's self-hosted gateway**

An operator who wants to know which sign-in, inference, managed settings, model discovery, and telemetry endpoints Anthropic's self-hosted gateway offers can ask the gateway directly, because it publishes that endpoint reference itself. The product is the Claude apps gateway, one of the gateways Claude Code can connect through. Sending it a `GET` request on the path `/protocol` returns the reference, which describes that gateway's own endpoints.